Performance optimization agents are specialized agents that analyze application performance, identify bottlenecks, and implement optimizations. That description comes from Anthropic's guide "Scaling agentic coding across your organization," which reflects insights as of August 2025. According to the guide, these agents can monitor database query performance, suggest indexing strategies, or optimize algorithm implementations based on production metrics.